Mei is a cloud architect whose company ships a Claude-based product through several clouds. One deployment runs on Amazon Bedrock and another on Microsoft Foundry. She needs to work out where the company could offer customers zero data retention paired with automated safety monitoring.

Anthropic's name for the relevant offering is Enterprise Frontier Safeguards (EFS). As of its December 17, 2026 announcement, EFS was in beta on the Claude Platform, Claude Platform on AWS, Amazon Bedrock, and Claude on Google Cloud. Support for Microsoft Foundry was described as "coming soon." For Mei's planning on that date, the Bedrock deployment sat on a platform where the beta was available, and the Foundry deployment did not yet. Her company would also have to be eligible to offer zero data retention with EFS.